**How do I navigate my tvOS app in the Claude Code Desktop simulator pane, and can I test swipes?**

*I want to move around by keyboard and verify my swipe handling.*

The iOS Simulator pane (public beta, macOS) shows a remote beside the Apple TV screen, and you can click its buttons. For keyboard control, click the TV screen first; then the arrow keys move, **Return** selects, and **Esc** goes back. To enter text, select a text field and type.

Swipes are the exception: test swipe and long-press gestures on a physical Apple TV. Apple TV simulators in the pane need Claude Desktop v18.35363.0 or later and the tvOS simulator runtime.